`Continue without your organization’s launcher?` is a card for SSH remote sessions in Claude Desktop 18.57950.1 or later. It replaces the card "This session needs your organization's launcher" in one case: the remote host's managed settings named the launcher that started the session, they now name none, and `claudeCodeProcessWrapperEnabled` is on. The **Continue without launcher** button makes a permanent change. The session moves to the AWS or Google sign-in on the host and leaves any sandbox that the launcher set up.